A beekeeper asks for a print to hang in her honey shed. She worries about two outcomes: a plain drawing of a bee, or an abstract pattern with no link to her work at all.

Anthropic's canvas-design skill, found in the anthropics/skills repository, has a step for connecting a request to abstract art. It is headed "Deducing the subtle reference" and marked as a critical step. Before creating the canvas, Claude is told to identify the subtle conceptual thread from the original request.

The topic then becomes, in the skill's words, a "subtle, niche reference embedded within the art itself," one that is "not always literal, always sophisticated." For the beekeeper, the order is set: Claude writes the design philosophy, finds the thread in what she asked for, and only then starts on the canvas with that reference built in.